**The distinct-entry limit on Claude Tag Bundle repository lists**

The distinct-entry limit caps a Bundle's repository list at 1,000 entries whenever a request adds to that list. It belongs to the Claude Tag API, a beta for Claude Enterprise organizations, where a Bundle grants Claude access through a write access list and a read-only list. Going over returns `400` with `repository_limit_exceeded`. An `owner/*` entry such as `acme/*` uses one slot, however many repositories the GitHub organization has. Updates that add no entry aren't subject to this limit or to the other repository limits.